Halfway through a warehouse inventory job, Lena's agent has just asked for a stock lookup, and her loop decides at that moment to shrink the history. She fears that the lookup will be dropped.

In the Anthropic Python SDK tool runner (`client.beta.messages.tool_runner()`, created with `betas=["compact-2026-09-04"]`), `runner.compact_before_next_turn()` only schedules a compaction, meaning a summary that replaces the earlier messages. The current turn finishes first, including any tool calls, and a turn that was paused with `pause_turn` is resumed and finished too. The runner then requests the summary, replaces its message history with the compaction response that the API returns, and carries on.

Two edge cases follow from the timing. If the current turn is the last one, the runner compacts and then stops. If Lena calls the method before she starts iterating, the compaction is the first request.